**Quick way to check that my skill files are where the Claude Agent SDK expects them?**

List them from the shell. Each skill is a `SKILL.md` file inside its own directory, so these two commands cover the project level and the personal level:

```bash
# Check project skills
ls .claude/skills/*/SKILL.md

# Check personal skills
ls ~/.claude/skills/*/SKILL.md
```

Project skills live in `.claude/skills/` and are available only in the current project. Personal skills live in `~/.claude/skills/` and are available across all your projects. If the files show up and the SDK still misses them, confirm that an explicit `settingSources` (`setting_sources` in Python) includes `user` and `project`. Also confirm that `cwd` points at or below the directory containing `.claude/skills/`, within the same repository.